**When Claude declines a request, does the PHP SDK give me anything beyond the stop reason?**

*I'm new to the Claude API and would like to log why a request was turned down.*

Yes. In the Anthropic PHP SDK, a message whose `stopReason` is `'refusal'` also includes a structured object called `stopDetails`. It has two properties that describe the refusal: `category`, which classifies it, and `explanation`, which explains it. You reach them as `$message->stopDetails->category` and `$message->stopDetails->explanation`. So `stopReason` tells you that a refusal happened, and `stopDetails` is where your logging code finds the reason in fields it can read directly.